**Reply to a colleague: credentials and headers for a Claude Console IP allowlist tool**

You asked whether the service account key on your inventory server can also maintain our IP allowlist, the list of address ranges that our Claude Console organization accepts. It can do half of the job.

For reading through the beta Admin API, there are four choices: a service account key, a personal key, a Console Admin API key, or an access token with the `org:admin` scope. If you stay with the service account key, check two things. It shouldn't be scoped to a workspace, and its linked account needs the admin role. The same two conditions apply to a personal key. Replacing the list is different: use an access token for that.

Your server probably exports the key as `ANTHROPIC_API_KEY`, which matters once you add the token as `ANTHROPIC_AUTH_TOKEN`. With both variables present, the SDK and the `ant` CLI send the key and leave the token unused. Clear the key in the shell that performs the write:

```bash
unset ANTHROPIC_API_KEY
```

You also mentioned a raw HTTP client. Each request to `/v1/organizations/ip_allowlist`, whether a `GET` or a `POST`, must carry the `anthropic-version` header and this beta header:

```
anthropic-beta: admin-ip-allowlist-2026-10-22
```

The SDK and `ant` add the beta header themselves, so Python code that calls `client.beta.organization.ip_allowlist` doesn't set it by hand.

As for trying this out on your individual Claude Console account: set up an organization first, since that step comes before any use of this API.